A database administrator looks after a mixed estate on AWS that grew through several acquisitions. Before he recommends a Claude add-on to his team, he wants to see which of Amazon's database products it mentions by name.

The listing for AWS Core, a plugin in the Claude plugin marketplace for building, deploying, and operating applications on AWS, gives him names to check. The database services it names include Aurora PostgreSQL/MySQL, Aurora DSQL, RDS, Oracle Database@AWS, DynamoDB, DocumentDB, Keyspaces, Neptune, and Timestream. They appear as part of the plugin's skills to select and operate databases. He goes down his inventory, which holds RDS, DynamoDB, Neptune and Oracle Database@AWS, and finds each one named. The listing is at claude.com/marketplace/plugins/aws-core, and it includes a link to view the plugin's source if he wants to look further.